`Unknown command` in an interactive Claude Code terminal session has simple recovery steps. Run the name the message suggests, such as `/help` in `Unknown command: /hepl. Did you mean /help?`. You can also type `/` followed by part of the name to see which commands this session offers. When the command is a documented one and Claude Code still calls it unknown, find its row in the commands reference and read the requirement named there.